**Q: I want to build a Claude tool's schema myself from Go values. I figure it's `weatherTool, err := toolrunner.NewBetaTool(...)`, same as the other constructors?**

That is the right function, but drop the `err`. In the Anthropic Go SDK, `toolrunner.NewBetaTool` returns only the tool, whereas `NewBetaToolFromJSONSchema` and `NewBetaToolFromBytes` each return a tool and an error. `NewBetaTool` gives you full control over the schema by taking an explicit `anthropic.BetaToolInputSchemaParam` between the description and the handler:

```go
weatherTool := toolrunner.NewBetaTool(
	"get_weather",
	"Get current weather for a city",
	anthropic.BetaToolInputSchemaParam{
		Properties: map[string]any{
			"city": map[string]any{
				"type":        "string",
				"description": "The city name",
			},
		},
	},
	handler,
)
```

In this call, `handler` is your execution function, which takes a `context.Context` and the tool input and returns `(anthropic.BetaToolResultBlockParamContentUnion, error)`.